**Q: With the Databricks Genie connector, Claude writes the SQL and Genie just runs it, right?**

No, the SQL comes from Genie. The Databricks Genie connector, listed on the Claude marketplace, splits the work differently. Claude sends a natural-language question. Genie takes that question, searches the enterprise's data, both structured and unstructured, and writes the SQL itself. What returns to Claude is an answer grounded in the Genie ontology, with deep links back to the Databricks sources cited in it. If the complete dataset behind a query is needed as well, the connector's `genie_get_query_result` tool fetches it.